`with_raw_response` results behave differently on the async client in Anthropic's Python SDK 1.0: parsing them has to be awaited. With the result held in a variable named `response`, the required form is:

```python
await response.parse()
```

Anthropic states this requirement for the async client. It is one of the changes in Python SDK 1.0, a breaking release whose migration guide includes before-and-after snippets for every change.